A turn-scoped system message that is already in a Claude Fable 5.1 conversation counts as part of the earlier turns, even after the Claude API has cleared it. These messages are `role: "system"` entries with `clear_at: "next_user_message"` (beta header `mid-conversation-system-clear-at-2026-08-21`). Deleting one, or changing its wording, is an edit to earlier turns. The consequence is that the thinking blocks which came after that message are invalidated, so the client adds new copies at the end and leaves old ones untouched.